The dot product is the quicker-to-compute twin of cosine similarity when comparing Voyage AI embeddings: the vectors are normalized to length 1, so the two measures are equivalent. Euclidean distance is also valid and produces rankings identical to cosine similarity, so all three order results alike. This Python example uses `voyageai` and NumPy:

```python
import numpy as np
import voyageai

vo = voyageai.Client()
documents = ["Rivers provide water.", "Hamlet endures in literature."]
doc_embds = vo.embed(documents, model="voyage-4", input_type="document").embeddings
query_embd = vo.embed(["famous plays"], model="voyage-4", input_type="query").embeddings[0]

similarities = np.dot(doc_embds, query_embd)
print(documents[np.argmax(similarities)])
```